**Recording the state of a run halted by its budget (Claude Managed Agents)**

An application that labels every exited run "finished" will mislabel one case in Claude Managed Agents. A session can go idle because of its budget and still be able to continue. Nothing resumes it except changing or removing that budget, so the client stops reading events at that point and should not file the run as ended for good. The case is recognizable by a `session.status_idle` event whose `stop_reason` is `budget_reached`, a non-terminal value.